A weekly check-in with an outside law firm looks routine, yet it can put theory, strategy, or concessions into writing that the sender never intended to record. That risk is the stated reason Anthropic's litigation-legal plugin, from the claude-for-legal GitHub repository, tells counsel not to send its drafted status emails without reviewing them. The caution is delivered through the send gate, the note appended to each draft by the `/oc-status` skill.